Knowing that a control exists on one platform does not establish that it exists on another. A team running Claude Fable 5.1 that wants to choose how mismatched `thinking` blocks are handled should look up support for its own platform before planning around those controls. A preserved-thinking migration report records the platform and model among its opening assumptions. What varies here is the availability of the preserved-thinking opt-in controls, which is specific to each platform.